**What shape of value does ExtraHeaders take?**

*New to the Anthropic SDK for C#. I found out there's an `ExtraHeaders` setting, but I can't tell whether to give it a list, a string or something else. Also, does it apply once or always?*

Give it a `Dictionary<string, string>` in which each key is a header name and each value is that header's value. `ExtraHeaders` is a property of `ClientOptions`, the settings object that you hand to the `AnthropicClient` constructor:

```csharp
using System.Collections.Generic;
using Anthropic;
using Anthropic.Core;

AnthropicClient client = new(new ClientOptions
{
    ExtraHeaders = new Dictionary<string, string> { ["anthropic-workspace-id"] = "wrkspc_..." },
});
```

It applies always: the client sends those headers on every request it makes to the Claude API. Keep the property on `ClientOptions`, since `new AnthropicClient { ExtraHeaders = ... }` doesn't compile.